The default starter pack in the policy-starter skill (ai-governance-legal plugin, Anthropic's claude-for-legal repository) is a suggested subset of its ten-item AI policy checklist. It applies to a law firm or in-house legal team that has never had an AI policy. The pack consists of items 1, 2, 3, 4, 5 and 9, which are Scope, Permitted and prohibited uses, Approval and review, Disclosure, Data handling, and Review cadence and ownership. For a first version, the skill suggests leaving out Training and certification, Incidents and reporting, Enforcement and the Glossary.